**I built two tools, `ask_manager` and `issue_refund`. Where does the approval gate belong in Managed Agents with async tools on?**

On `issue_refund`. When a Claude Managed Agents session has async tools, an approval holds a single call and not the agent. The agent's other work goes on while that call waits for a decision, and a custom tool like `ask_manager` that asks a person doesn't stop that work either.

You have two ways to gate it. Put `always_ask` on the tool that performs the action, or check the approval inside your own code that issues the refund. Also look at what else the agent has, because it can reach the same goal another way before anyone answers. If all work must stop while a person decides, create the session without async tools.